`workflows` is the setting that controls dynamic workflows on the `multiagent_20261001` type in Claude Managed Agents (beta). Dynamic workflows let an agent start workflow runs, which suit work with many pieces, such as hundreds of documents. The setting is enabled by default. It ends up on when an agent is created with this type, or switched to it, with `workflows` omitted or with `workflows: null`. An update that sends `workflows: null` also enables it.